Existing Claude Messages API code needs little rework to let the server reconstruct a conversation before the model is called. The request stays a Messages request, and the reply stays an ordinary message. You attach one beta header, `message-threads-2026-08-12`, to every request involved, and you add one field named `thread`. Those two additions opt the request in to message threads, which are in beta. The Python call below opens one:

```python
client = anthropic.Anthropic()

reply = client.beta.messages.create(
    model="claude-sonnet-5-6",
    max_tokens=1024,
    messages=[{"role": "user", "content": "Let's review my travel itinerary."}],
    betas=["message-threads-2026-08-12"],
    thread={"type": "create"},
)
```